**The customer already has a user profile, or serves Claude to others**

Some customers call for extra reading before a platform on Amazon Bedrock begins their Enterprise Frontier Safeguards (EFS) setup. An existing user profile (the record identifying a customer to Anthropic) is one trigger. Purchasing API access from the platform is another, and so is having downstream customers to whom they serve Claude. In those cases, Anthropic's guidance on other kinds of end customer comes first. The S3 bucket and KMS key are also settled in advance, whoever the customer is. The procedure that follows, run once per EFS customer, is end customer onboarding.